**A healthy key behind a closed door**

"Should we just make a new key?" asks an engineer on a hotel concierge chatbot. Claude requests have been returning 400 errors since an IP allowlist was added to the company's key service, although the key shows no problem.

A new key isn't the fix. The workspace uses customer-managed encryption keys (CMEK), so Anthropic has to call the company's key management service. The error `cmek_key_network_blocked` reports that the service's network access controls, for example a KMS firewall or an IP allowlist, blocked that call. The key itself might be healthy.

The change belongs in the network rules: allow Anthropic's published IP addresses in the key management service. If those addresses are already allowed and the configuration looks correct, the team should contact Anthropic support.